An Azure customer who wants to pay for Claude up front with credits won't find that option, because charges are settled only after the usage has happened. Invoices come monthly, built from pre-tax quantities of Claude Consumption Units (CCUs) that Anthropic reports to the Azure Marketplace every hour. Tax is then handled by the Azure Marketplace itself. These postpaid terms belong to Claude in Microsoft Foundry.